**My job ran twice, and the second run says the token is spent**

*I'm new to this. A request in a message thread was refused, my retry on another Claude model went through, and then the queue replayed the job a minute later. The 5 minutes weren't up, so why the 400?*

Time isn't the problem here. With fallback credit (beta, `fallback-credit-2026-07-01`), a token that comes from a message thread is good for a single redemption, and your first retry used it. Any later use returns:

```text
fallback_credit_token: has already been redeemed; retry without it
```

Resending the token won't help. If you still need that request to run, send it with `fallback_credit_token` left out.